An operations associate customizing her firm's copy of a Word report needs to know how small the three-year numbers table is meant to be and which tables should catch the eye first. The equity research template of the S&P Global tear-sheet skill, in the `anthropics/financial-services` repository, sets both.

The Financial Summary table uses 8pt text (size: 16) with a row height of 240 DXA, DXA being the unit the template gives for that height. This is the tightest spacing of any template in the skill.

The Valuation Snapshot, which shows trailing and forward multiples such as P/E and EV/EBITDA, and the Consensus Estimates table, which shows what analysts expect, use slightly larger 8.5pt text. They occupy the visual center of the page, because analysts scan these two first.